**Is there a downside to splitting into two requests?**

*I figured sorting the ticket first and then having Claude write the reply is a free win. More steps, better answers, no cost to users?*

It isn't free, because your customers wait longer. In that workflow the second request can't begin until the first one has finished, so the reply arrives later than it would from a single request.

You take on that delay in exchange for more accurate replies, and the accuracy shouldn't be assumed. Your test has to show that the workflow really produces better replies. Run it on real tickets, grade the results against your written definition of a good reply, and confirm that the gain is there before accepting the wait.